**Q: Claude Science was cloning a lab repo on my MacBook and died partway with `Operation not permitted`. The repo has a bundled Mac app in it, if that matters. What now?**

The bundled app is the likely cause. When Claude Science (beta) uses **Run directly on this Mac** or remote control, its code runs in a sandbox, and that sandbox blocks some file names used by Mac apps in order to help protect the Mac. A `git clone` can therefore stop when it reaches a Mac app stored in the repository. Ask Claude to get the rest of the repository and leave the app out, for example: "Fetch everything in this repo except the Mac app."